**Can I drop the raw KMS ARN into the URL path?**

*Building the request for one registered key on Claude Platform on AWS. I concatenate the ARN straight onto `/v1/organizations/external_keys/`. Also, I scoped the IAM statement to my workspace ARN. Good?*

Both parts need a change. In `/v1/organizations/external_keys/{id}`, the `{id}` segment is the AWS KMS key ARN in URL-encoded form, so encode the ARN before appending it. That applies to `GET` (`GetKey`), `POST` (`UpdateKey`), and `DELETE` (`DisableKey`) on that path.

For the policy, the actions that manage customer-managed encryption key registrations are account-scoped. Specifying a workspace ARN on them has no effect, so set `Resource: "*"` in the statement.